A release engineer adds a pipeline step that calls a Model Context Protocol (MCP) server. He has the application's ID and secret, and his first draft opens the MCP connection straight away, leaving him unsure where those credentials are supposed to go.

With the MCP OAuth Client Credentials extension, the credentials go to the authorization server, the service that issues tokens. The client must request an access token there using the client credentials grant, and it must do so before connecting to the MCP server. It then passes the token in the `Authorization` header of its HTTP requests to the MCP server:

```
Authorization: Bearer <access_token>
```

The pipeline step therefore has a fixed order: fetch the token from the authorization server first, then send MCP requests that carry this header.